**Q: Getting a 400 on my Claude Managed Agents config. I named a custom tool `mcp__tickets` because it wraps a ticket service. Is the name the problem?**

Yes. A custom tool (one that your application executes) has three naming restrictions in Managed Agents, and breaking any of them returns a 400 error:

- The name can't begin with `mcp__`.
- The name can't begin with `ant__`.
- The name can't equal a built-in agent tool's name: `bash`, `read`, `write`, `edit`, `glob`, `grep`, `web_fetch` or `web_search`.

Rename yours to something like `lookup_ticket`. The same fix applies to a custom tool called `read` or `web_search`: choose a distinct name such as `read_customer_record` or `search_catalog`.